**Case discussion: the administrator and the reviewer disagree**

An administrator of a Claude Enterprise organization said that she had left network egress for code execution switched on. A reviewer's report showed `code_execution_network_egress_enabled` as `false`. Both were right.

The reviewer had no administrator Console access. He had used the Compliance API's Get effective organization settings endpoint, which exists so that someone in his position can compare a linked organization with a documented baseline for retention windows, content redaction, single sign-on enforcement, the IP allowlist and session duration.

That endpoint returns what is in force, and the last-stored configuration is only the starting point. Regulatory restrictions (such as HIPAA), feature-availability rules, organization-type defaults and inter-feature dependencies are all applied before a value comes back. Here a dependency explained the gap. Code execution itself was off, and the egress row is `false` whenever that is so.

The pair then listed other rows where the same kind of disagreement could arise:

- `sso_provisioning_mode` reports a configured SCIM mode (SCIM is the System for Cross-domain Identity Management) only while directory sync is enabled.
- `ip_allowlist_enabled` is `true` only when two conditions hold together: the allowlist is on, and it has at least one active range. The ranges appear in a separate `string_list` row, `ip_allowlist_ip_ranges`, with a value such as `["10.0.0.0/8", "203.0.113.0/24"]`.

The administrator's next question was who had turned code execution off. The settings response could not say, because it shows the state at read time and snapshots nothing. Changes to most of these settings surface as events in the Activity Feed, so the reviewer went there to look for the person and the time. He also noted that the current results of Anthropic's recommended security controls come from Security posture in the Compliance API.